`{"detail": "..."}` is an error body that Glean-compatible backends sometimes return. The enterprise-search skill's API reference, in Anthropic's claude-tag-plugins repository, says to treat it as a backend convention and not as part of Glean's spec. On Glean, a structured body is documented for `403` and `422` on `/search`. Other 4xx responses, and all errors from `/getdocuments`, have no published body schema and may be empty or plain text.